**I'm sending Claude a couple of photos in one message. How do I make it clear which one I'm talking about?**

Put a short text label in front of each image, such as `Image 1:` and `Image 2:`. You can then refer to each picture by name, both in the prompt and in follow-up turns. The `user` content array alternates label and `image` block, then ends with the question. In this Python SDK example, `image1_data` and `image2_data` are base64-encoded PNG strings:

```python
client = anthropic.Anthropic()
message = client.messages.create(
    model="claude-opus-5-6",
    max_tokens=1024,
    messages=[{
        "role": "user",
        "content": [
            {"type": "text", "text": "Image 1:"},
            {"type": "image", "source": {"type": "base64", "media_type": "image/png", "data": image1_data}},
            {"type": "text", "text": "Image 2:"},
            {"type": "image", "source": {"type": "base64", "media_type": "image/png", "data": image2_data}},
            {"type": "text", "text": "How are these images different?"},
        ],
    }],
)
```